**Q: We run Claude Code through Amazon Bedrock, so I assumed we get no usage telemetry at all. Is there a way to see sessions and token counts?**

That assumption is mistaken. Claude Code's usage monitoring is an OpenTelemetry export, and it is available on all API providers: Claude for Teams or Enterprise, Claude Console, Amazon Bedrock, Google Cloud's Agent Platform, and Microsoft Foundry. The export covers sessions, tools, and tokens. It differs from the Claude Code analytics dashboard, which is offered for Teams, Enterprise, and Console. For a Bedrock deployment, the OpenTelemetry export is the capability to set up when you want session, tool, and token data, and your spend is visible in AWS Cost Explorer.